# Code review: the first commit of a Claude plugin

A developer submits two files for a Claude plugin, a folder of skills, connectors, commands, and agents that people install together. The manifest is committed as `.claude-plugin/plugin.json`:

```json
{
  "name": "Expense_Tool_V1",
  "version": "1.0.0"
}
```

The MCP connector file is committed as `.claude-plugin/.mcp.json`, with the team's API key pasted into it.

**Move the connector file.** Nothing except the manifest belongs in `.claude-plugin/`. Put `.mcp.json` at the plugin's top level with the rest of the files.

**Remove the API key.** Everyone who installs the plugin receives its files, so a key or any other secret in `.mcp.json` is handed to each of them.

**Rename the plugin now.** The `name` value is how people install the plugin and refer to it. It should consist of lowercase words joined by hyphens and be specific to the product, so the capitals and underscores have to go. The `V1` suffix invites a later rename, but the name must never change after release. The `version` field already carries the version number.

**Fill in the manifest.** Every Claude surface and Anthropic's directory read six fields: `name`, `displayName`, `version`, `description`, `author`, and `license`. The `author` value is an object with `name` and `url`.

The revised manifest:

```json
{
  "name": "expense-reports",
  "displayName": "Expense Reports",
  "version": "1.0.0",
  "description": "File, track, and approve expense reports from a conversation, using your finance system's connector and your company's approval rules.",
  "author": { "name": "Example Corp", "url": "https://example.com" },
  "license": "MIT"
}
```